`/law-student:cold-call-prep`, a skill in the Law Student plugin of Anthropic's anthropics/claude-for-legal repository, adjusts its predicted questions to the professor's style, using the notes in `~/.claude/plugins/config/claude-for-legal/law-student/CLAUDE.md`. For a professor known for hypo-heavy calls, meaning many hypotheticals, it weights Application/Hypo questions. For a policy-heavy professor it weights Policy/Theory. For a fact-heavy Socratic professor, described as "Paper Chase style", it weights Facts plus Holding.